An open-source maintainer, Leila, sees her automated release to the MCP Registry (in preview) end in "invalid audience". A contributor proposes a shortcut: have the pipeline always download whatever build of the publishing tool is newest, so the problem never returns.

The fix for this error in the GitHub Actions workflow is to update `MCP_PUBLISHER_VERSION` to a compatible release and then rerun the workflow. That variable selects which release of the `mcp-publisher` tool the job downloads, and the error means the selected binary is too old for the registry deployment. Leila edits the value in `.github/workflows/publish-mcp.yml`:

```yaml
env:
  MCP_PUBLISHER_VERSION: v1.8.1 # change to the compatible release tag
```

She declines the shortcut. The example workflows pin a specific release and verify its Sigstore bundle before extracting it, so upgrades should name the intended release tag deliberately instead of switching to the mutable `releases/latest` URL.